**The agent I'm building on Claude Managed Agents only triages issues on a public GitHub project. Does its token still need the `repo` scope?**

For issues alone on a public repository, `public_repo` is enough. The required scopes by action:

| Action | Scope |
| --- | --- |
| Clone private repos | `repo` |
| Create PRs | `repo` |
| Read issues | `repo` (private) or `public_repo` |
| Create issues | `repo` (private) or `public_repo` |

If the agent later starts creating pull requests, or the repository is private, it needs `repo`. Whatever the task, use a fine-grained personal access token limited to the minimum required permissions, and avoid handing over a token with broad access to your GitHub account. Managed Agents is in beta under `managed-agents-2026-04-01`.